A long-running autonomous cyber investigator built on Claude, with Claude Code and the Claude Agent SDK as the building tools, is the subject of a startup profile dated July 22, 2026. The investigator is called the Recon Agent, and the company behind it is Outtake. Michael Segner wrote the profile for Anthropic's "How startups build with Claude" series, where it carries the title "How Outtake built a cyber investigator on Claude."